**Questions and answers: accepted risks in Compliance API Security posture results**

In Security posture results from the Claude Compliance API, an entry's `status` can be `failed_check_accepted_risk` or `attested_accepted_risk`. Such controls have an accepted risk, and the `passed` rating includes every control whose accepted risk is in effect. The results come from `GET /v1/compliance/organizations/{organization_id}/security_posture`.

**Can my script cancel an accepted risk by reading it?**
No. A call to the endpoint ends no attestation, whatever the entry's `attestation` field holds. When a control looks different right after your request, the request did not end anything.

**Nobody touched our settings. How can the result be new?**
Settings are only one input. The arrival of an end date can alter a result, and so can a change by Anthropic to a recommended value. These are examples rather than a complete list.

**Does the wording of a value matter?**
It does. Each entry reports a `current_value`, such as `"Off"` for `directory_sync_enabled`. Should Anthropic reword a current value, an accepted risk on that value is not in effect. When a control with an accepted risk reads differently from before, compare the text of `current_value` between the older and newer responses.

**Where do I get the older response for that comparison?**
From your own storage. The endpoint keeps no result from a call, so the earlier wording is available only if you saved it.

**If `attestation` is `null`, did nobody attest?**
Not necessarily. The response shows only certain attestations, so a `null` is not proof that none was made.